**Q: Am I right that in the plugin-dev platform-aware command example, Windows gets `NUL` as its null device while everything else gets `/dev/null`?**

That's right. In the marketplace-considerations reference of the command-development skill (plugin-dev plugin, anthropics/claude-plugins-official), the platform-aware slash command first sets a `PLATFORM` variable from `uname`, then branches on it:

```bash
if [ "$PLATFORM" = "Windows" ]; then
  # Windows-specific handling
  PATH_SEP="\\"
  NULL_DEVICE="NUL"
else
  # Unix-like handling
  PATH_SEP="/"
  NULL_DEVICE="/dev/null"
fi
```

The same branch also sets the path separator. Windows receives `PATH_SEP="\\"` alongside `NULL_DEVICE="NUL"`, and the `else` branch, commented as Unix-like handling, receives `PATH_SEP="/"` and `NULL_DEVICE="/dev/null"`. The platform-appropriate implementation comes after these assignments.